**Q: Claude Code's JSON output now has `\uXXXX` sequences where raw characters used to be. Will this break my parser?**

A JSON parser gets the same values as before. Claude Code 2.1.311, released October 26, 2026, changed how `--output-format json` and `stream-json` write three kinds of characters inside strings: DEL, C1 control characters and Unicode format characters. They began to be written as `\uXXXX` escapes, a standard JSON way to spell a character by its code. Parsed values were unchanged, so a script that decodes the JSON sees identical strings. The difference is visible only in the raw text of the output, which matters if you compare or search that text without parsing it first.